**Where do I actually set up a claude.ai connector so Claude Code can use it? And on our Team plan, who can add one for everyone?**

A connector is an MCP server added in claude.ai, so the setup happens on the website. Add the server at claude.ai/customize/connectors, then complete whatever authentication it requires, also in claude.ai. After that, run `/mcp` in Claude Code and it shows up in the list, marked as coming from claude.ai. Claude Code has to be using your claude.ai subscription login as its active authentication method for the connector to load.

On Team and Enterprise plans, an Owner can add servers for the whole organization.